The Cyber Verification Program is one of Anthropic's verification programs, which control access to limited availability models. An organization requests access by applying to the program that covers its use case, and only verified organizations can use such models. In the Message Batches API price table, the label applies to three Mythos versions. Claude Mythos 5.2 costs $4 input and $20 output per MTok (million tokens) in batches, while Claude Mythos 5.1 and Claude Mythos 5 cost $5 input and $25 output per MTok.